**Q: I added `"claude-opus-5"` to `deniedModels` to retire Opus 5, and now Opus 5.5 has vanished from the `/model` picker as well. That's a bug, right? They're different IDs.**

It's the intended behavior. In Claude Code's `deniedModels` setting, a model ID that has no minor version also covers later minor versions, so `"claude-opus-5"` blocks Opus 5.5 along with Opus 5. To block Opus 5 alone, spell out the minor version as zero:

```json
{
  "deniedModels": ["claude-opus-5-0"]
}
```

With `"claude-opus-5-0"`, this entry no longer touches Opus 5.5. The key belongs in managed settings, since Claude Code ignores it elsewhere, and it requires v2.1.283 or later.